**Q: Was it someone at Brex who called Claude Code an "everything tool"? And what did that refer to?**

Yes. The phrase belongs to Hércules Gimenes, Software Engineering Lead on the Product AI team at Brex, the intelligent finance platform. In Anthropic's article dated October 30, 2025, "everything tool" describes Claude Code, Anthropic's agentic coding solution, as useful for integrating Brex's domain knowledge with external best practices. The article applies the term to a range of work at Brex, running from content designers building technical tools to data analysts democratizing access.